The athenaPatient MCP connector, offered in the athenahealth (beta) listing on the Claude marketplace, lets a user put questions about their athenahealth medical record to Claude. The listing names three kinds of request: explaining a lab result, reviewing what happened at a recent visit, and creating charts. Those charts can show lab values or vitals, with blood pressure and heart rate given as examples of vitals.